**Q: We run a third-party deployment of Claude Desktop. We have a server in `managedMcpServers`, so MCP servers from users' own config files are blocked for good, right?**

No, that effect is time-limited. A server in `managedMcpServers` keeps out MCP servers from users' and repositories' Claude Code files only until January 6, 2027, at the earliest.

Claude Desktop v19.56994.1 (December 22, 2026) added a dedicated key for third-party (3P) deployments, `strictPluginOnlyCustomization`. Giving it this value keeps those MCP servers out:

```json
["mcp"]
```

The order matters. To keep the servers out after that date, first update all devices to 19.56994.1, and then set `strictPluginOnlyCustomization`.